**Q: Participants will miss doses now and then, and our product is thawed before use. Where does that kind of practical detail go in the FDA Clinical Protocol Template in Anthropic's clinical-trial-protocol skill?**

Both points fall under Section 6.1.2, Dosing and Administration, of that template in anthropics/healthcare. It asks you to describe any specific instructions to study participants about when or how to prepare and take the dose(s), including how delayed or missed doses should be handled. Any specific instructions or safety precautions for administering the study intervention go there too. For your thawed product, the template says to discuss, if appropriate, the maximum hold time before administration once the product is thawed or mixed.